A head of IT at a bank notices that accounting has an AI tool for invoices, while two other departments are each asking for a separate tool to read their own paperwork. He wonders whether to approve both requests.

Anthropic's article "Building AI agents for financial services," dated October 30, 2025, says that the key to scaling agents is moving from point solutions, the one-off tools built for individual problems, to shared infrastructure that serves multiple departments. Its example is a document processing capability used across the organization. The same AI system that automates bank reconciliations and invoice processing can help compliance teams analyze regulatory documents and can support various departments with financial data extraction. According to the article, each department contributes use cases that strengthen the core capability and benefits from improvements driven by other teams.